Likely student errors get their own visible spot in a differentiated math plan rather than being tucked into a table cell or running prose. After the table that compares the Below, At and Above tiers comes a single note-style `callout`, where any tier that needs it receives up to 2 sentences naming the error pattern and what the teacher can say. The math reference of the `k12-lesson-differentiation` skill in anthropics/k12-teacher-skills calls this block the misconception watch.